The Tactiq plugin for Claude, which lets users search, read and summarise meeting transcripts and summaries from Google Meet, Zoom and Microsoft Teams, provides nine tools. Its Claude marketplace listing names them in alphabetical order:

```
expand_transcript_excerpt
get_generation_status
get_meeting
get_meeting_artifact
get_transcript
get_transcript_excerpts
list_meeting_artifacts
list_recent_meetings
search_meetings
```